The founder of a bookkeeping app calls the Claude API on behalf of many small businesses. When a bakery signs up, she wants the requests made for the bakery to be tied to that customer.

The Claude API beta handles this with user profiles. A user profile is a registration of one of an organization's end customers. She creates one with Create User Profile:

```
POST /v1/user_profiles
```

The call registers the bakery and returns an ID, which her app then sends on the requests it makes for that customer.

To review who has been registered, she uses List User Profiles:

```
GET /v1/user_profiles
```

This lists the user profiles in her organization, newest first by default, so a recent sign-up such as the bakery appears near the top.